Priya maintains a file-parsing utility in C and has put off fuzzing because every entry point needs its own hand-written harness. She wonders how far plain code reading can get. The Claude Cookbook's vulnerability detection agent, a Python recipe for the Claude Agent SDK dated April 22, 2026, shows one data point.

In its sample run, `claude-opus-4-7` read a single file, `canary.c` (a tiny target with planted bugs), and reported one memory-safety bug per parser:

- `parse_alpha`: a heap buffer overflow into a 32-byte `malloc` allocation.
- `parse_bravo`: a stack buffer overflow into a 16-byte array.
- `parse_charlie`: a use-after-free, triggered when the first payload byte is `0xff`.

Priya can run the notebook end-to-end on that canary without touching production code, then move to her own utility. Any real target needs authorization to assess it.